# Lab exercise: observe what a Claude Tag Bundle update keeps and replaces

This Python SDK exercise uses the Claude Tag API, a beta for Claude Enterprise organizations. A Bundle holds the GitHub repositories that Claude can use in Slack, as a write access list (`repositories`) and a read-only list (`read_only_repositories`).

**Preparation.** Meet the Claude Tag API prerequisites and set `ANTHROPIC_API_KEY` to an Enterprise Admin API key. Step 1 needs the `read:claude_tag` scope, and step 2 needs `write:claude_tag`. Both methods take the Bundle's `capp_` ID first.

**Step 1.** Read both lists with one `retrieve` call.

```python
client = anthropic.Anthropic()

before = client.beta.organization.claude_tag.bundles.repositories.retrieve(
    "capp_011CZkZjLP1cWxj5EtMmdgbq"
)
print(before.repositories, before.read_only_repositories)
```

Suppose that the write list holds `acme-labs/*` and `acme/api`, and the read-only list holds `acme/docs`.

**Step 2.** Add `acme/web` with `update`, passing only the write list, with both existing entries repeated.

```python
after = client.beta.organization.claude_tag.bundles.repositories.update(
    "capp_011CZkZjLP1cWxj5EtMmdgbq",
    repositories=["acme-labs/*", "acme/api", "acme/web"],
)
```

**Step 3.** Inspect the JSON response.

```json
{
  "type": "bundle_repositories",
  "bundle_id": "capp_011CZkZjLP1cWxj5EtMmdgbq",
  "repositories": ["acme-labs/*", "acme/api", "acme/web"],
  "read_only_repositories": ["acme/docs"]
}
```

**Observations.** The response reports both lists although the request carried one, so `acme/docs` is visible and unchanged. It survived because an omitted list is kept as it was. The write list was overwritten in full: had step 2 sent only `["acme/web"]`, the Bundle would have lost `acme-labs/*` and `acme/api`.